**Worked example: reading a /comp-analysis report on uploaded bands**

Suppose an HR manager pastes the company's comp bands, or uploads them as a CSV, into `/comp-analysis`, a skill of the HR plugin in Anthropic's knowledge-work-plugins repository. The skill then has Claude analyze placement, identify outliers and compare the data to the market. The report follows this template:

```markdown
## Compensation Analysis: [Role/Scope]

### Market Benchmarks
| Percentile | Base | Equity | Total Comp |
|---|---|---|---|
| 25th | $[X] | $[X] | $[X] |
| 50th | $[X] | $[X] | $[X] |
| 75th | $[X] | $[X] | $[X] |
| 90th | $[X] | $[X] | $[X] |

**Sources:** [Web research, compensation data tools, or user-provided data]

### Band Analysis (if data provided)
| Employee | Current Base | Band Min | Band Mid | Band Max | Position |
|---|---|---|---|---|---|
| [Name] | $[X] | $[X] | $[X] | $[X] | [Below/At/Above] |

### Recommendations
- [Specific compensation recommendations]
- [Equity considerations]
- [Retention risks if applicable]
```

The manager reads the market table first. It gives base, equity and total compensation at four percentiles, the 25th, 50th, 75th and 90th, and Claude is told to include location adjustments and company-stage context. A sources line beneath the table says where the figures came from.

Band Analysis appears only when data has been provided, as it has here. Each row sets an employee's current base beside the band's minimum, midpoint and maximum, and marks the position as Below, At or Above.

Recommendations close the report, covering compensation, equity considerations and, if applicable, retention risks. The band table shows base pay alone, while the skill's advice is "Total comp, not just base": equity, bonus and benefits should be included for a complete picture.